**Q: When a nonconformance turns out to be the supplier's fault, `ncr-writeup` hands that flag straight to the supplier quoting skill, correct? This is in Claude for Manufacturing.**

No, the flag comes from `root-cause-capa`, and two handoff contracts are involved. (A handoff contract is a file defining the data one skill emits and another consumes.) The `ncr.md` contract passes the nonconformance from `ncr-writeup` to `root-cause-capa`, and it is used in chains 2 and 5 of the plugin's numbered skill chains. The `supplier-caused-flag.md` contract then passes from `root-cause-capa` to `supplier-quote-request`, and it belongs to chain 5 only. The plugin's contracts table lists no contract running directly from `ncr-writeup` to `supplier-quote-request`.